Members of a coworking space report broken chairs and slow printers through a C# helpdesk, and Claude summarizes the reports. The developer would like one record for the whole summary step, with Claude's share of the work nested beneath it.

OpenTelemetry spans, each recording one operation, nest this way when the Anthropic C# SDK is called inside the application's own span:

```csharp
using var tracerProvider = Sdk.CreateTracerProviderBuilder()
    .AddSource("com.anthropic.sdk.csharp*")
    .AddSource("MyService")
    .AddConsoleExporter()
    .Build();

AnthropicClient client = new();
var source = new ActivitySource("MyService");

using (source.StartActivity("summarize_issues"))
{
    var message = await client.Messages.Create(parameters);
}
```

The hierarchy has three levels: the helpdesk's `summarize_issues` span contains the SDK span, and the SDK span contains the Claude API span. The tracer provider, which collects spans from named sources, must have `"MyService"` added with `AddSource` next to `com.anthropic.sdk.csharp*`.